**Q: Why doesn't the seo-ai-visibility catalog refresh fix my lowest-scoring products first? That seems like the obvious order.**

A: The skill, part of Anthropic's Small Business plugin, deliberately orders by revenue and not by score. Claude is told to sort products by units sold or by revenue over the last 90 days, start at the top of that list, and tell the owner that this is the ordering it is using. The reasoning concerns the owner's attention: every batch of rewrites needs the owner's approval, and fixing a product that sells one unit a year wastes that attention. A batch header in the skill's example shows the ordering openly:

```
Batch 3 of 17 — products 51-75, ranked by 90-day revenue
```